**The `claude ultrareview` trust question**

`claude ultrareview` is the Claude Code subcommand that starts ultrareview, a research preview cloud code review, without an interactive session. Run it in a folder you haven't trusted and it first asks:

```text
Trust <folder>? [y/N]
```

Answering `y` trusts the folder. Give that answer only when you trust the folder's code, since git and Claude Code can then run programs named in its git configuration and project settings. Answering `n`, pressing Enter, or pressing Ctrl-C at the question makes the subcommand exit with code 1.